**Creating content versus analyzing data**

Some AI systems only analyze existing data, while others make new content in response to a request. Producing new material, rather than just examining what is already there, is the trait that separates one kind of AI from the rest. Systems with that trait are called generative AI, and the group includes large language models like Claude, the AI assistant from Anthropic.